Samira runs a nightly agent that drafts release notes, and she wants her logs to say why each turn ended. She reads the reason from every reply Claude sends, but the column is almost always blank.

She is looking at `stop_reason` on `AssistantMessage`, the Python Agent SDK's dataclass for assistant responses. That field is usually `None`. A turn's stop reason should be read from `ResultMessage`, the final message with cost and usage information, which has its own `stop_reason` field:

```python
async for message in query(prompt="Draft the release notes"):
    if isinstance(message, ResultMessage):
        print(message.subtype, message.stop_reason)
```

The loop belongs inside an async function run with `asyncio.run()`. One value Samira may see there is `"refusal"`, which means the model declined to respond. The field on `ResultMessage` is also typed `str | None`, so her logger should still accept an empty value.